**I put `/tmp/build` in Claude Code's sandbox `allowWrite` on a fresh Linux machine, figuring the build would create the folder on its first run. The writes still fail. Why?**

Check whether the folder exists yet. On Linux and WSL2, an entry in `sandbox.filesystem.allowWrite`, the list of extra places sandboxed commands may write, does nothing when its path isn't there. You have to create `/tmp/build` yourself beforehand, and then the entry has something to apply to.

A separate case is a file at one of the sandbox's protected paths. When that's what needs changing, make the edit by hand.